**I remember `/effort ultracode` forcing Claude Code to `xhigh`, and `/effort ultracode off` just erroring out. Is that still how it works?**

You are remembering the behavior of versions before Claude Code v2.1.284. In those versions, `/effort ultracode` set the session's effort level to `xhigh`, and `/effort ultracode off` failed with `Invalid argument`.

From v2.1.284, ultracode, the setting that has Claude plan a dynamic workflow of many subagents for each substantive task, runs at whichever effort level the session uses, and `/effort ultracode off` is the way to turn it off. One route still changes the effort level: launching with `claude --effort ultracode` starts the session with ultracode on and also sets effort to `xhigh`.